**Decision guide: matching a research need to Fiscal.ai in Claude**

An analyst weighing the Fiscal.ai connector for Claude can compare each requirement with what its Claude marketplace listing states.

**Do you need numbers soon after a company reports?** The listing says that fundamental metrics and ratios, the measures of a company's reported financial performance, are delivered minutes after earnings are reported.

**Must each number be checkable?** By the listing's account, every figure is verifiable, because direct links lead to the source filing behind it.

**Are core financials too coarse for your question?** The server goes further, supplying revenue segments (the parts that make up total revenue), adjusted metrics and KPIs (key performance indicators) specific to the company being studied. Someone asking which part of a business brings in the most revenue would look to the segment data.

**Does the work involve share prices?** Historical and current market quotes are combined with the fundamental data. The listing credits that pairing with enabling equity research that is grounded and audit-ready, carried out with what it calls "unmatched speed".

**What does the connector add to Claude?** Its tool list has two entries, `execute_code` and `api_docs`.

The statements about timing, verifiability and speed are the listing's own claims about Fiscal.ai.